**Is there one support team for Claude Models on Google Cloud (Anthropic managed), or two?**

*We just subscribed, and I'm writing our on-call runbook. Who do we contact when something breaks?*

There are two, and the kind of problem decides which one you contact. Claude Models on Google Cloud (Anthropic managed) is the Claude API, run by Anthropic and reached through your Google Cloud project, and its support is divided between the two companies.

* **Google Cloud Support** (https://cloud.google.com/support) covers your Google Cloud account, access, and billing.
* **Anthropic Support** (https://support.claude.com/en/articles/9015913-how-to-get-support) covers Claude itself, which includes models, API errors, and rate limits.

In the runbook, list both contacts. Route a billing question to Google Cloud and a question about an API error to Anthropic.